# Briefing: Highlights and Exports in the Readwise Plugin for Claude

**Subject.** This briefing covers two groups of tools in the Readwise plugin from the Claude marketplace: those for highlights in Reader documents and those for exporting Reader documents. A tool here is a named operation that the plugin exposes to Claude, and every tool in these two groups begins with the prefix `reader_`.

**What the listing claims.** According to the plugin's marketplace listing, the exposed tools let users "trivially triage" their library, organize it, and "give Claude access to every word of everything you've read." That assessment belongs to the listing.

**Highlights in Reader documents.** Going by their names, three tools cover getting, creating and annotating:

```
reader_get_document_highlights
reader_create_highlight
reader_set_highlight_notes
```

The first gets a document's highlights, the second creates a highlight, and the third sets notes on a highlight. A user who has finished a long essay in Reader might, for instance, ask Claude to pull up its highlights, add one more, and attach a note to it.

**Exports.** Exporting is divided between two tools:

```
reader_export_documents
reader_get_export_documents_status
```

Running an export of Reader documents is the job of `reader_export_documents`. Checking where an export stands is a separate job, handled by `reader_get_export_documents_status`. These are the only two tool names in the plugin's list that contain the word "export".